**Runbook: a nightly job that declines unneeded limit increases**

*Purpose.* Claude Enterprise members who click **Request more usage** in claude.ai create spend limit increase requests. This job uses the Spend Limits API and the Python SDK to decline those from members who still have plenty of room. It runs with an Enterprise Admin API key that has `read:spend_limits` for listing and `write:spend_limits` for denying.

*Step 1: fetch the queue.*

```python
import anthropic

client = anthropic.Anthropic()

pending = client.beta.organization.spend_limits.increase_requests.list(
    status=["pending"], limit=50
)
for request in pending:
    print(f"{request.id}: {request.status}")
```

*Step 2: read the context.* A pending request includes `spend_summary`, a live view of the requester's current effective spend limit and period-to-date spend, so the job needs no second call per member. When the summary could not be computed, the field can be `null`. Leave those requests for a person to review.

*Step 3: decline.* `POST /v1/organizations/spend_limit_increase_requests/{id}/deny` resolves a pending request as `denied`.

```python
client.beta.organization.spend_limits.increase_requests.deny(
    "slir_01AbCdEfGhIjKlMnOpQrSt", suppress_notification=True
)
```

Anthropic emails the member about the decision by default. Keep `suppress_notification=True` when your own system sends the message, and drop it otherwise.

*If the job dies midway.* Denials can be replayed. A deny call on a request that is already `denied` returns 200 with the existing resource.

*If a deny call is rejected.* Check whether the request became `approved` after the job listed it. The endpoint refuses to deny an approved request, which lets the job separate a conflicting decision from a harmless retry. Report that case instead of repeating the call.

*Limits.* All eight Spend Limits endpoints share 60 requests per minute per organization, and calls beyond that return 429.